**"Changes too small to see"**

"Changes too small to see" are edits to a Claude-powered app whose best-case gain sits inside the eval's noise floor, the range in which a score difference cannot be told from noise. In a hill-climbing loop, where each change is kept or reverted according to the eval result, the decision on such an edit comes down largely to chance. A string of them is costly, because each one consumes a full eval pass and the loop learns nothing from it.